Data Access is the default audit log type for API routes of Claude Models on Google Cloud (Anthropic managed): a route has this type unless another is specified for it. Messages, message batches, models, files and skills routes all use it. The only other type for the `claude.googleapis.com` service is Admin Activity. Data Access logs need to be turned on.